The code execution tool version `code_execution_20260521` is a suggested upgrade for projects that use `code_execution_20250522` and are migrating from Claude Opus 4.1 to Claude Opus 5.6. It is an upgrade to consider during the move. The text editor tool is held to a firmer rule in the same migration: `text_editor_20250728` is the only version of it that Claude Opus 5.6 accepts.